**Q: Our board is particular about wording. How much of our style does the corporate-legal plugin pick up from the past minutes I upload?**

The cold-start-interview skill in Anthropic's claude-for-legal repository tells Claude to extract eight things from those seed minutes:

- Overall structure and section order
- Header format (company name, meeting type, date, location)
- Attendance recording format
- Discussion depth: long-form narrative, action minutes or hybrid
- Exact resolution language, such as "RESOLVED, THAT" or "BE IT RESOLVED"
- Exhibit referencing convention
- Signature block format
- Standard recitals or boilerplate that appear in every set

The extracted format is written as a `**Minutes template:**` block in `## Board & Secretary` in the plugin config. The board-minutes skill builds future drafts from your extracted structure, discussion depth and resolution language.